During code review on a crossword-clue generator, a new teammate points at the line that sends Claude a description of the expected JSON shape. He asks out of curiosity what stays behind once the call returns: the prompt, the clues, or the shape description.

The project uses structured outputs, which make Claude's response follow a JSON schema sent with the request. Their eligibility for Zero Data Retention (ZDR) is qualified. Prompts are not stored, and neither are Claude's outputs. The one thing cached is the JSON schema, for up to 24 hours since it was last used. In the crossword project, the puzzle prompts and generated clues are therefore not stored, while the schema that lists the clue fields is cached, and the 24 hours count from its most recent use.

One exception belongs in the answer as well: restrictions apply to Covered Models.